**What is meta-summarization with Claude?**

*Someone on my team keeps saying we should "summarize the summaries" for our long legal filings. Is that a real technique, and how does it work?*

It is, and the name for it is meta-summarization. It is a chunking method that you implement in your own code around calls to the Claude API:

1. Break the document into smaller, manageable chunks.
2. Have Claude summarize each chunk separately.
3. Combine the chunk summaries into one meta-summary of the entire document.

The approach addresses a common situation in legal summarization, where a long document, or many related documents handled at once, surpasses Claude's context window (the amount of text that fits in one request). Each chunk is processed on its own, and the final step works from the summaries.